A warehouse-automation team's exporter first lists Claude sessions, then downloads each transcript. A single handler deals with the "Try again later." 503 in both stages by aborting the run, so one bad spot costs the whole night's data.

The Compliance API's retention overrides 503 for local sessions (those that run on users' machines) calls for a different response in each stage.

On the list endpoint, the message says `for this page`. Either restart later without the `page` parameter, or narrow the `created_at` window until the request succeeds and export the skipped range separately on a later run.

On the retrieve and messages endpoints, it says `for this session`. Skip that session ID, finish the rest of the export, and retry the session on a later run. Begin that session's messages walk without `page`, since messages cursors expire 24 hours after the walk's first page.